`/doctor prompt-audit`, which has Claude review your instruction files for outdated or conflicting content, has two prerequisites. It requires Claude Code v2.1.283 or later. It also runs through the bundled `/claude-api` skill, so that skill must be on: the audit is unavailable while `/claude-api` is turned off in `skillOverrides` or with `disableBundledSkills`.